Tracing a Claude Tag Slack workspace's setting values back to the settings level each one comes from does not depend on passing `include_inherited=true`; the information is returned with or without that option. In the Claude API's beta Get Slack Workspace operation, `GET /v1/organizations/claude_tag/slack_workspaces/{id}`, the response field that carries it is called `sources`.